Code execution on the Claude API works with many kinds of files uploaded through the Files API. The types its Python environment can process include CSV, Excel workbooks (.xlsx and .xls), JSON and XML. Images are covered in JPEG, PNG, GIF and WebP format. Text files are handled too, such as .txt, .md and .py, among others.